# Design note: which URLs the token and registration fields accept

**Context.** A Claude Enterprise connector for an MCP server behind an MCP tunnel can use **Tunnel OAuth configuration**, a setting in which an Owner enters the authorization server's URLs. Two of its fields, **Token endpoint** and **Registration endpoint (optional)**, restrict where they may point.

**The rule.** These fields accept a URL in only two places: under `tunnel.anthropic.com`, or on the same origin as **Authorization endpoint**, where origin means scheme, host and port together. The reason is that Claude sends the token exchange and the client credentials to these URLs.

**Tunnel form.** The normal choice is an `https://` URL on the tunnel hostname of the authorization server's route:

```text
Token endpoint:        https://auth.abc123.tunnel.anthropic.com/oauth/token
Registration endpoint: https://auth.abc123.tunnel.anthropic.com/oauth/register
```

The registration line is mandatory with dynamic client registration and must be blank when the organization brings its own OAuth client.

**Public form.** A public `https://` URL works too, provided Claude can reach it and its origin matches the authorization endpoint's. A different port or host breaks the match.

**The neighboring fields.** **Authorization endpoint** follows an opposite restriction: it can't sit under `tunnel.anthropic.com`. Members' browsers load it, and tunnel hostnames accept only Claude, so it is an `https://` URL that is public or on the corporate network, with the browser-facing host and port, such as `https://sso.example.corp/authorize`. **Issuer** need not be reachable by Claude at all. Claude validates against it without connecting, so the internal `https://` identifier from the server's metadata and tokens, for example `https://sso.example.corp:8443`, is entered as is.